**DPoP in the MCP Inspector**

DPoP (RFC 9449) produces sender-constrained tokens, and the MCP Inspector can request DPoP-bound tokens as defined by the experimental MCP DPoP extension. The option is off by default and set per server:

| Client | How to turn it on |
| - | - |
| Web | **Use DPoP (sender-constrained tokens)** in Server Settings → OAuth Settings |
| CLI | `--dpop` |
| mcpdo | `mcpdo connect --dpop` |
| TUI | **X** on the Auth tab |
| Catalog file | `"oauth": { "dpop": true }` |